A spreadsheet-modeling agent works for one consulting firm inside a sandbox, often longer than a single token stays valid. The back end already renews the firm's token on a schedule, and the developer asks how the new value reaches the agent.

Under Linked billing, part of the Claude Platform OAuth beta, that delivery path is the developer's to build. The firm's OAuth access token, which can bill only the firm, is refreshed by the back end. The back end then sends each new token to code in the sandbox over the developer's own channel. The receiving code runs as the agent's user and writes the token to a credentials file in a `credentials` directory with mode `0700`. It creates a new file with mode `0600` and renames it over the previous one.